Section 9.4.2 of the clinical trial protocol template in the anthropics/healthcare clinical-trial-protocol skill asks how results for each primary endpoint will be presented. Examples are adjusted means (least-squares means, LSMEANS) with standard errors, odds ratios with 95% confidence intervals, prevalence rates and number-needed-to-treat. It also asks how assumptions required for certain analyses will be checked, citing proportional hazards, transformations or, when appropriate, nonparametric tests, and which populations from Section 9.3, Populations for Analyses, will be analyzed.